To keep a Claude Managed Agents (beta) coordinator delegating only to agents that you created and listed yourself, turn off inline agents in both places where delegation happens: spawned subagent threads and workflow runs. The roster in each `predefined_agents` list then defines who can receive work. In a `multiagent_20261001` config the switch is the `inline_agents` field, set to `{"type": "disabled"}` once in `subagents` and once in `workflows`. In this Python sketch, `reviewer` and `test_writer` are existing agents.

```python
subagents = {"type": "enabled", "predefined_agents": [reviewer.id, test_writer.id, {"type": "self"}],
             "inline_agents": {"type": "disabled"}}
workflows = {"type": "enabled", "predefined_agents": [reviewer.id],
             "inline_agents": {"type": "disabled"}}
multiagent = {"type": "multiagent_20261001", "subagents": subagents, "workflows": workflows}
```